**Q: What changed for Windows users in Claude Code 2.1.126?**

Three changes in that release were specific to Windows. When the PowerShell tool is enabled, Claude Code 2.1.126 treats PowerShell as the primary shell instead of defaulting to Bash. It also began detecting PowerShell 7 when it was installed via the Microsoft Store, via MSI without PATH, or as a `.NET global tool`. The third change concerns the clipboard: clipboard writes no longer expose the copied content in process command-line arguments, which are visible to EDR/SIEM (security monitoring) telemetry. That clipboard change also fixed a bug in which selections larger than 22KB didn't reach the clipboard.